A wedding-planning agent talks to a vendor directory and to a couple's shared photo album. Some sessions never see the directory's tools at all. Others reach the album for a while and then get locked out.

These are two separate behaviors of a self-hosted Claude Managed Agents server.

Missing tools come from a failed connection to an MCP server. Some failed MCP connections aren't retried, so waiting inside the same session might not bring the tools back. You might need to start a new session to recover them.

The lockout comes from OAuth. Refreshing an OAuth token works only when the host of the token endpoint is allowed on your server. Without that, the agent keeps access until its token expires and then loses it. Allow the album provider's token endpoint host to prevent this.